**Cloud session can't write to a Windows code folder**

*Claude Code gave me `does not let a cloud session write into a folder that Windows or PowerShell runs code from`. I assume I can rephrase the request and have Claude try the write again?*

This one isn't fixed by asking Claude. You have to make the change yourself, on the computer that the message names. The message says that cloud sessions are not allowed to write into folders from which Windows or PowerShell runs code, and your target folder is one of those.

Find the computer's name in the message text, go to that machine, and apply the edit by hand.